A medicinal chemist is preparing for a group meeting and has taken a dozen screenshots of one protein, each showing a different pocket. She would prefer something she can click through while she talks.

With Claude Science in Claude, she can ask for an interactive page that has viewers for her results, such as protein structures, molecules or tables. A plain request in the chat is how to get one:

"Make a page that shows this structure and lets me click each binding site."

The request names the result to show and what she wants to do with it. If she is on a Team or Enterprise plan, interactive viewers need **Artifacts** turned on, and an Owner can check that under **Organization settings > Artifacts**.